**My understanding is that the confirmation gate in the ip-legal portfolio skill only affects marking things as filed, and running reports is unaffected. Is that so?**

That's right. The consequential-action gate is the confirmation step in `/ip-legal:portfolio --update` that comes before a maintenance filing or fee payment is recorded, and it questions users whose Role is Non-lawyer. The portfolio skill, in Anthropic's claude-for-legal repository, tells Claude not to set a deadline's `status` to `filed` past this gate without an explicit yes.

Three activities do not require the gate: refreshing statuses, generating reports and surfacing upcoming deadlines. You can run `/ip-legal:portfolio --report` without confirming anything about filings.